Getting the rest of a broken stream from a Claude 4.5 or earlier model starts with keeping whatever the Messages API delivered before the failure. That saved partial response goes into a fresh request as the opening of a new assistant message, and streaming that request returns what was missing. The fresh request is called a continuation request. The assistant-message placement is specific to these models, since Claude 4.6 and later take the partial response in a user message. Don't continue partial output from structured outputs or strict tools; send that request again.